Suppose Claude is researching a question with web search and running code along the way. Both are server-side tools, so the Claude API handles the back-and-forth in a sampling loop on its own servers, with nothing for the client to execute. The loop is not unbounded. If the task needs more iterations than the limit allows, the API returns what it has so far and marks the response with `stop_reason: "pause_turn"`. Client code should read that value as a turn that can be continued, not as a final answer.